**Whose Sentry login does Claude Tag use?**

*If I tag Claude and ask about an error, is it going into Sentry as me? Or as whichever admin set it up?*

Neither. The Sentry connector in Claude Tag connects with Claude's own credential rather than any person's. When someone in a channel where the connector is on asks Claude to pull an error or stack trace, the request to Sentry runs on the token that was entered for Claude in the connect form, not on the account of the person asking. The recommended credential for this is a Sentry internal-integration token, scoped to the projects Claude should read.